A directory for logs is one of the things to put in place before running the Linux example that joins a Zoom Video SDK session. In the Session Join Pattern guide of the partner-built Zoom plugin, published in Anthropic's knowledge-work-plugins GitHub repository, the step is a single command, `mkdir -p ~/.zoom/logs`. The resulting location, inside the user's home directory, is `~/.zoom/logs`.